At a company that makes firmware for e-bikes, the issue tracker is visible only inside the office network. The team wants an agent to read defect reports and update their status, and one engineer assumes that he must first build a relay to the outside world.

With self-hosted Claude Managed Agents, he can skip that. A Model Context Protocol (MCP) server gives agents tools for working in another system, such as an issue tracker, and the self-hosted server makes its MCP connections from inside the company's network. Internal tools therefore work without an MCP tunnel. The server connects only to hosts on its allowlist, so the tracker's MCP host must be allowed first. This setup matches both typical reasons for using MCP servers: agents that read or update data in a team's service, and internal tools that are reachable only from the organization's network.